API-side probes settle whether a given change really keeps Claude's prompt cache for an API customer. A probe tests the change through the Claude API itself. It is needed because reports about cache retention that come from first-party product surfaces do not transfer to API customers, whose requests follow a different serving path. Any such claim, for instance that an effort change leaves the cache in place, should be checked with a probe before an app depends on it.